**Q: I've got samples from several batches. My understanding is that the `seurat_v3` method picks variable genes straight from raw counts and can take the batches into account. Correct?**

Correct, and it is the approach that the data preparation reference of the scvi-tools skill in Anthropic's Bio-Research plugin recommends for multi-batch data. The scanpy call is:

```python
sc.pp.highly_variable_genes(
    adata,
    n_top_genes=2000,
    flavor="seurat_v3",
    batch_key="batch",
    layer="counts"
)
```

With `layer="counts"` the function uses the raw counts stored in that layer, and `batch_key="batch"` names your batch column. The combination of the `seurat_v3` flavor and `batch_key` selects genes that are variable across batches. This example keeps 2,000 highly variable genes.